**Answer first, then grade yourself**

The student, not Claude, rates each flashcard, and the rating comes only after an attempt. A question appears with its answer withheld; the student replies or enters "skip" / "don't know"; the answer is revealed; the student picks one of four self-assessments, namely `right`, `partial`, `wrong` or `don't know`; and that choice drives an update to the card's progress bucket and next review date. These five steps make up the per-card flow in `--drill` mode of the flashcards skill, found in the law-student plugin of Anthropic's claude-for-legal repository.